**Q: For the custom dashboard on my Claude eval hillclimb, I was planning round1.html, round2.html and so on. Good idea?**

Use one file. A page that you build in addition to the hillclimb builder's `report.html` gets regenerated in place, under the same name, whenever a step or a round (one try at improving the score) finishes. Don't produce a fresh file for each step.

Two display defaults go with that. When a round hasn't finished yet, label it in the form `N/M cases`, so a reader can see that the round is partial. And any long content should start out collapsed. These are defaults for the parts you build yourself, and you can adapt them to the data and to what the user wants.